**Q: Newer Sonnets keep the older Sonnet's options, right? I bumped 5.5 to 5.6 and left my thinking config alone.**

Not this option. If your config is `thinking: {type: "between_tools"}`, the setting that turns thinking off on Claude Sonnet 5.5, it belongs to that model alone. Every other model answers with a 400: `"thinking.type.between_tools" is not supported for this model.` Claude Sonnet 5.6 and Claude Opus 5.6 are both in that group. Swapping in `{type: "disabled"}` is a 400 on those two models as well, so for them omit `thinking` and lower `output_config.effort`. Send `between_tools` only when the model is `claude-sonnet-5-5`.